Naming an environment variable or option, deciding which credential wins, interpreting a header, choosing telemetry values, shaping a helper or touching the guard on non-streaming `max_tokens` and timeouts are all decisions where a contributor to the `anthropic` Ruby gem starts from what the other SDKs do. Doing something different is treated as the exception, and a deliberate divergence should be called out in the pull request. The rule is written in the anthropic-sdk-ruby repository's CLAUDE.md.